**Design note: prompt layout for a physician's assistant on Claude**

*Goal.* The tool sends Claude several patient files and asks for information that helps a doctor diagnose reported symptoms. Inputs can exceed 20k tokens, so long context practices apply.

*Template.* Double-brace names are placeholders for file text.

```xml
You are an AI physician's assistant. Your task is to help doctors diagnose possible patient illnesses.

<documents>
  <document index="1">
    <source>patient_symptoms.txt</source>
    <document_content>
      {{PATIENT_SYMPTOMS}}
    </document_content>
  </document>
  <document index="2">
    <source>patient_records.txt</source>
    <document_content>
      {{PATIENT_RECORDS}}
    </document_content>
  </document>
</documents>

Find quotes from the patient records that are relevant to diagnosing the patient's reported symptoms. Place these in <quotes> tags. Then, based on these quotes, list all information that would help the doctor diagnose the patient's symptoms. Place your diagnostic information in <info> tags.
```

*Order.* The files sit near the top and the request comes last. Putting long data ahead of the query, instructions, and examples helps performance on all Claude models. Test results show gains in response quality of up to 30 percent from a closing query, with complex multidocument inputs benefiting especially.

*Hierarchy.* The content is a collection of files, so the tags nest to match: `<documents>` holds one `<document index="n">` per file. Each file carries a `<source>` subtag naming it and a `<document_content>` subtag with its text. Other metadata can take subtags of its own.

*Naming.* Tag names describe their contents and stay the same across every prompt in the tool.

*Two-step output.* Claude extracts passages into `<quotes>` before writing findings into `<info>`. For current Claude models (Claude 4.6 and later, and Claude Haiku 4.5), quoting first helps keep attention on the relevant text and away from the rest.